`SdkPluginConfig` is the TypedDict in the Python Agent SDK (the `claude-agent-sdk` package) that configures how a plugin is loaded. It holds two fields. The `type` field must be the literal `"local"`, since local plugins are the only kind currently supported. The `path` field is a string that points to the plugin directory, and either an absolute or a relative path is accepted.

```python
class SdkPluginConfig(TypedDict):
    type: Literal["local"]
    path: str
```